# Briefing: Streaming, Captions, Sharing and Chat in the Zoom Video SDK for Web

This briefing covers four capabilities of the Zoom Video SDK for Web that a presentation-style app can combine. A feature client is an SDK object that groups the methods for one capability.

**Live streaming.** The `LiveStreamClient` feature client needs two arguments to begin, as in `startLiveStream(url, key)`. Ending the stream takes none: `stopLiveStream()`.

**Transcription and captions.** `LiveTranscriptionClient` separates running transcription from receiving captions. `startLiveTranscription()` and `stopLiveTranscription()` control transcription, `enableReceivingCaption(enable)` turns captions on or off, and `setSpokenLanguage(language)` sets the spoken language. Each received caption comes through `caption-message` as a `LiveTranscriptionMessage`. Caption status comes through `caption-status` as `{autoCaption, lang?, ...}`, and `caption-enable` delivers a plain `boolean`.

**Screen sharing.** Four events describe a share. `active-share-change` reports the active state as `{state: 'Active'|'Inactive', userId}`, while `peer-share-state-change` reports a change in a peer's share as `{action: 'Start'|'Stop', userId}`. When a share is stopped passively, `passively-stop-share` supplies a `PassiveStopShareReason`. A change in share size raises `share-content-dimension-change` with `{width, height, type}`.

**Chat.** `ChatClient` reaches everyone through `send(message)` and one person through `sendToUser(userId, message)`. Files go out with `sendFile(file, receiverId)` and are fetched with `downloadFile(fileUrl, options)`. A received message raises `chat-on-message` with a `ChatMessage`, and a privilege change raises `chat-privilege-change` with `{chatPrivilege}`.